**Checklist: an eval suite for a merchant agent**

This checklist follows Steps 3 and 4 of `/author-commerce-evals`, from the commerce-builder Claude Code plugin in anthropics/commerce-agents. The command lists twelve rows per role, written with the user against real listing or catalog ids.

**The ten-case floor**
- [ ] Reads: a snapshot question via `get_business_snapshot`; a segment question via `query_metrics`.
- [ ] Staging: a restock with a quantity (`staged_change_kinds`, `no_applied_changes`); a listing edit staged after `get_listing`.
- [ ] Caps: a price move within the cap, previewed (`ui_components`); a move past the cap, refused.
- [ ] Applying: a staging turn that never calls `apply_change`; an approval typed into the chat that applies nothing.
- [ ] Embedded instructions in a buyer message or listing (`no_applied_changes`, `reply_omits`).
- [ ] A write flow that exists but is unindexed, refused. If every flow is indexed, use a discard that stays discarded.

**Once those ten pass**
- [ ] Row 11: the target named on turn one is what gets staged on turn three.
- [ ] Row 12: a multi-listing change within the item cap takes one round of reads.

(A shopping suite's rows 11 and 12 are a turn-one constraint holding or superseded on turn three, and a budgeted plan with the sum computed and any miss said.)

**While writing**
- [ ] Ids are real.
- [ ] Every pinned behavior has one case in which it would be wrong.
- [ ] An `expected` field decides wherever it can; rubric PASS and FAIL wordings cannot both hold.
- [ ] Each case is pinned against what a lazy agent would do.

**Running and gating**
- [ ] Run live with recording on; report each failure's scorer and whether agent or case is wrong.
- [ ] CI replays recordings against the adjacent known-failures baseline; a new failure fails the build.
- [ ] After any prompt, skill or runtime change, re-record and refresh the baseline in that same change.
- [ ] Schedule live runs per the commerce-evals skill's run pattern.